**Design note: routing progress and log notifications in an MCP client**

Our client targets Model Context Protocol (MCP) version 2026-07-28 and dispatches incoming JSON-RPC notifications on `method`. Two messages serve as test fixtures.

The first is a progress update:

```json
{
  "jsonrpc": "2.0",
  "method": "notifications/progress",
  "params": {
    "progressToken": "oivaizmir",
    "progress": 50,
    "total": 100,
    "message": "Reticulating splines..."
  }
}
```

The handler looks up the pending request by `progressToken`, because that value was given in the initial request and ties the update to it. With `progress` at 50 and `total` at 100, the interface can display 50 percent along with the text from `message`. Since `total` is supplied only if known, the handler falls back to showing the rising `progress` number when the field is absent.

The second is a server log message about a failed database connection:

```json
{
  "jsonrpc": "2.0",
  "method": "notifications/message",
  "params": {
    "level": "error",
    "logger": "database",
    "data": {
      "error": "Connection failed",
      "details": {
        "host": "localhost",
        "port": 5432
      }
    }
  }
}
```

This handler records `level` as the severity and `logger`, when present, as the origin. It stores `data` without assuming a structure, because any JSON serializable type may appear there.

We keep the log handler in its own module. The `notifications/message` notification is deprecated as of protocol version 2026-07-28 and remains in the specification for at least twelve months, so isolating it lets us drop it later without touching progress handling.